Planning next year's infrastructure work, a developer at a solar-panel installer pencils in "swap signing authority when the admin page nags us". The company supplied that authority itself when connecting Claude to its job-quoting server.

This setup is the "Your own CA" option of a Claude Enterprise MCP tunnel, where CA stands for certificate authority, and the plan would miss the deadline. With this option the CA has to be replaced more than 90 days before it expires. The warning on the tunnel's page appears only 30 days before the last valid connect token or CA expires, which is too late here.

An Owner or Primary Owner can read the CA's expiry date on the tunnel's page under **Organization settings > Tunnels** in claude.ai. The developer counts back more than 90 days and schedules the replacement there, deploying the new CA before an Owner revokes the old one.